**I've tuned /draft-content in Claude Cowork until it writes the way we want. My five teammates all prompt differently, though. Can they use my version?**

Yes, share the customized skill with them. Once you've edited /draft-content, the drafting skill from the Marketing plugin, it carries your voice rules, your CTA (call to action) library and your standard asset list.

Sharing it means every writer and campaign owner produces content from the same brand baseline. It also changes what review is for: with voice already handled by the shared skill, reviewers can concentrate on the idea behind a piece rather than its tone.